**Q: Can I configure an MCP server to attach my bearer token or an OIDC token when it POSTs event webhooks to me?**

The MCP Events extension, as specified in SEP-3415 (created 2026-10-05, status Final), has no mechanism for that. Webhook deliveries cannot pass through bearer tokens, perform an OAuth client-credentials grant, or attach OIDC identity tokens on the tenant's behalf. HMAC signing is the only authentication that the extension defines between the MCP server and the callback endpoint.

The proposal says these options may be considered for a future revision if deployment experience warrants it. If your endpoint demands such credentials, register a forward proxy under your control as the callback. It terminates HMAC and re-authenticates to your internal services.